**Q: Our app is built in React. Am I right that the Intercom plugin for Claude Code can set up the Intercom Messenger for that, and that I just name the framework in the command?**

Yes on both counts. The plugin's Install Messenger skill supports React, and you invoke it with `/intercom:install-messenger` followed by your chosen framework. For React, the command is:

```
/intercom:install-messenger react
```

Running it scaffolds a secure integration of the Messenger, Intercom's chat widget, for that framework. React is one of several supported options. The plugin's listing names React, Next.js, Vue, Angular, Node.js, Python, PHP and Ruby, and it adds "and more," so those eight are not the complete set.